**Q: New to Python logging. I added it for the commands my app runs for Claude's bash tool, but where do the records end up, and what else belongs in them?**

Suppose you configured logging like this:

```python
logging.basicConfig(level=logging.INFO, format="%(asctime)s %(message)s")
```

The records then go to `stderr` by default. To keep them as an audit trail for the Claude API bash tool, direct them to a file or to your logging pipeline.

Besides the command and its output, include whatever connects a record to the request in your application. Two examples are the end user and the `tool_use_id`, the identifier that matches your `tool_result` to the `tool_use` block in which Claude asked for the command.